**One property, two locations: ES256 in `openid-client` v5 and NextAuth.js v4**

Both `openid-client` v5 and NextAuth.js v4 use the property `id_token_signed_response_alg` to state which signing algorithm they expect on an ID token. An app that uses either library for Sign in with Claude sets it to `ES256` to accept ES256-signed tokens.

**When it is needed.** If the library rejects an ID token, read the `alg` value in the token's header and compare it with the algorithm that the library expects. Anthropic signs with ES256 until the app is switched to RS256 in the Claude Console, so a library expecting RS256 can turn away a real token.

**`openid-client` v5 (JavaScript).** The property belongs in the client's metadata:

```js
const clientMetadata = {
  // other client metadata
  id_token_signed_response_alg: "ES256",
};
```

**NextAuth.js v4 (JavaScript).** The property belongs inside the provider's `client` option:

```js
const provider = {
  // other provider settings
  client: { id_token_signed_response_alg: "ES256" },
};
```

These locations apply to the versions named. For another version or another library, look up the algorithm setting in that library's own documentation.

**Beta status.** Anthropic offers signing in with Claude as a Beta Service. It is prerelease software governed by the Service Specific Terms together with the customer's agreement with Anthropic, such as the Commercial Terms of Service. During the beta its endpoints, parameters and behavior can change, and it might not be suitable for production use.